The pitch-deck skill in Anthropic's anthropics/financial-services repository, which fills investment banking pitch deck templates with data, comes with four reference files and tells Claude to read all of them at the start of a task. `formatting-standards.md` covers text, bullets, tables, charts and alignment. `slide-templates.md` gives content mapping guidance for common slide types. `xml-reference.md` holds PowerPoint XML patterns for tables, shapes and arrows. `calculation-standards.md` lists financial formulas used for verification, such as CAGR and consensus. The skill says not to wait until issues come up before opening them.